Fatima's trip-planning agent runs on several hosts. To keep conversations alive when a user lands on a different machine, she wrote a cron job that copies the whole home folder between servers, and it keeps falling behind.

For transcripts, the Claude Agent SDK offers a purpose-built mechanism: configure a `SessionStore` adapter, which persists session transcripts across hosts. Without one, transcripts stay on the container's filesystem and vanish on a restart, a scale-down, or a move to another node.

The adapter replaces only part of her cron job. `CLAUDE.md` memory files and other working-directory artifacts, like the itineraries her agent writes, require a storage strategy of their own. A mounted volume or an object-store sync are two such options. Fatima's design ends up with two pieces: a `SessionStore` for transcripts and separate storage for files.